Two laptops in the same office report different migration results, and Aisha, the endpoint administrator, can't see why. Her Claude Enterprise organization is HIPAA-ready, and one laptop runs an older release of Claude Desktop.

The version explains it. After a move from a cloud provider to Claude Enterprise, Claude Desktop records each user's progress in `history-import-status.json`, where `pending` lists steps that haven't run. In a HIPAA-ready organization, Claude Desktop 18.19841.0 and later doesn't leave `skills`, `plugins`, and `marketplaces` in `pending`.

On releases before 18.19841.0, the entry stays `in_progress` with `skills` in `pending`, and `plugins` and `marketplaces` can appear there too. Aisha's script treats such an entry as finished when `pending` names nothing beyond those three steps. An entry with another step in the list, such as `sessions` or `projects`, doesn't meet that rule.